**Decision guide: which control fits which need for a Claude agent on Google Cloud**

Teams securing Claude agents in production can match their needs to the controls taught in "Claude on Google Cloud: Monitoring and Securing Agents at Scale". This on-demand technical webinar comes from Anthropic and Google Cloud, with Roy Arsan (Applied AI, Anthropic) and Ivan Nardini (Developer Relations Engineer, AI/ML, at Google Cloud) as featured speakers. It covers how to build agents with the Claude Agent SDK, how to put guardrails on every tool call, and how to send traces and audit events into Google Cloud Observability.

**If each agent needs its own bounded identity,** look at Agent Identity, Cloud IAM, and Agent Gateway. The webinar shows how to use these three to give each agent a scoped identity.

**If rules must differ by agent or by user,** the same three technologies apply. They are presented as the means of enforcing both per-agent policies and per-user policies.

**If the worry is prompt injection, tool poisoning, or data leakage,** the relevant topic is Model Armor. The webinar's claim is that Model Armor is designed to detect those threats and block them at runtime, meaning while the agent is running.

**If policy has to apply each time the agent uses a tool,** turn to Anthropic's Claude Agent SDK itself. According to the webinar, the SDK has hooks and permission layers, and with them developers can enforce policy on every tool call.

A single deployment can have several of these needs at once, and the webinar treats all of the controls within one session on production agents.